A platform engineer feeds Claude Code telemetry into a dashboard shared with other AI tools, all following the OpenTelemetry GenAI semantic conventions. Claude Code's input token figures look strangely small beside the others.

The definitions differ. In Claude Code's telemetry, three input counts leave out tokens read from or written to the prompt cache: `input_tokens` on the `claude_code.llm_request` span, `input_tokens` on the `api_request` event, and the `"input"` type of the `claude_code.token.usage` metric. The GenAI semantic conventions, by contrast, recommend an input total that includes both cache reads and cache writes.

Copying `input_tokens` straight into a conventions-style input field therefore undercounts by whatever went through the cache. She needs a total that adds cache reads and writes back in, for example by summing `input_tokens`, `cache_read_tokens`, and `cache_creation_tokens` from the span or event.